**Q: I'm new to this. After a call with Claude Meetings is over, can I still get anything out of it, like asking what we decided?**

You can. Claude Meetings, which Anthropic launched in beta on November 12, 2026 to bring Claude into video calls, lets you go back later to meetings you were part of and ask Claude about them. Each meeting has its own page in claude.ai with the notes, transcript and anything Claude built. Looking ahead works too: you can add Claude to the next meeting from your calendar in claude.ai.